**How the vector database decides what is "closest"**

Picture a user's question and each stored text chunk as vectors, which is what their embeddings (lists of numbers) are. The angle between the question's vector and a chunk's vector shows how alike the two are. In the retrieval-augmented generation (RAG) flow from Claude Academy's "Building with the Claude API" course, the vector database takes the cosine of that angle to determine which chunks best match the query before a prompt is built for Claude. The name of this measure is cosine similarity.